Two questions come up once an agent for a Claude Code plugin has been written: whether the file is structured properly, and whether the agent triggers as it should. The plugin-dev toolkit's agent-development skill names one script for each. Checking an agent file's structure is the job of `validate-agent.sh`, while testing for correct triggering is handled by `test-agent-trigger.sh`. The skill lists both under `scripts/` as utility scripts.